**Q: We want the Claude apps gateway to send its telemetry to Google Cloud. Can it authenticate with the Google credentials it already has?**

It can, starting with Claude Code 2.1.284. That release added a Google option for the destinations configured in the Claude apps gateway's `telemetry.forward_to` setting. The option is written like this:

```
auth: { google: {} }
```

With it on a `telemetry.forward_to` destination, telemetry can be exported straight to Google Cloud's OTLP endpoint using the gateway's own Google Cloud credentials. The `google` value is an empty object in the form that the release notes give, and the credentials used for the export are those of the gateway.